**Q: Tracing config for a Claude MCP tunnel: which component consumes the domain, and which consumes the token?**

Both values start in the Claude Console. Open the tunnel and find the **Connection** section: **Domain** looks like `abcd1234.tunnel.anthropic.com`, and **Token** appears when you click the eye icon.

The MCP tunnels quickstart (the feature is in research preview on Claude Platform) stores them in two shell variables:

```bash
export TUNNEL_DOMAIN=YOUR_TUNNEL_DOMAIN_HERE
export TUNNEL_TOKEN='eyJ...'
```

`TUNNEL_DOMAIN` lands in two places: the server certificate, as its CN and subject alternative names, and the `tunnel_domain` setting in the proxy config. `TUNNEL_TOKEN` has one consumer, the `cloudflared` container, which receives it as an environment variable.